A newly hired paralegal signs in to his agency's Claude deployment without trouble and can see his own account. He can't send Claude a message, though, and he guesses that he needs administrator rights.

In Claude for Government, two separate things are attached to a user. The role decides what the user can manage. The seat tier decides which models the user can use and how much. A user with no seat tier can sign in and view their account but can't send messages to Claude, which matches what the paralegal is seeing. Administrative power is a matter of role and is not the missing piece in that case. If he has no seat tier, he needs one before he can send messages, and the tier that he receives sets his models and his amount of usage.